Planning a family reunion, a retired teacher has to sort out a hotel, a restaurant table, a tour, rides and someone to fix the porch steps. He wants to know which of his usual apps he can bring into Claude.

The everyday-life connectors that Anthropic made available on April 23, 2026 cover much of that ground. A connector gives Claude access to a service on the user's behalf. The fifteen in that launch were AllTrails, Audible, Booking.com, Instacart, Intuit Credit Karma, Intuit TurboTax, Resy, Spotify, StubHub, Taskrabbit, Thumbtack, Tripadvisor, Uber, Uber Eats and Viator. Anthropic said at the time that more were on the way, so if an app he relies on is missing from those fifteen, he can check the full list at claude.ai/directory/connectors.